**Decision Guide: Does the CrowdSec Skill for Claude Cover Your Task?**

The CrowdSec plugin in the Claude marketplace is an operational skill whose listing presents Claude as a hands-on CrowdSec operator. Its four stated activities are installing, configuring, operating and debugging CrowdSec, and it also covers the cscli tool. The table matches common situations to the areas of the CrowdSec lifecycle that the skill includes.

| Your situation | Area covered by the skill |
|---|---|
| CrowdSec is not yet installed, or needs a newer version | Installation and upgrades |
| You need to manage collections from the hub | Hub collection management |
| You need a bouncer in place | Bouncer deployment |
| You want the WAF/AppSec component | WAF/AppSec setup |
| You want to join the CrowdSec Console | Console enrollment |
| You are working on LAPI or CAPI connections | LAPI/CAPI connectivity |
| You currently rely on fail2ban | fail2ban migration |

**If the task is a bouncer,** compare your stack with the seven targets named in the listing. They are iptables and nftables, along with nginx, traefik, caddy, haproxy and apache.

**If something is broken,** see whether the symptom belongs to one of the three troubleshooting categories that the listing names. The skill offers structured diagnostic steps for parsing failures, for alerts that are missing, and for blocking issues.